**Q: Does dose justification in the anthropics/healthcare clinical-trial-protocol template cover only the product being tested?**

It covers the control as well. Section 4.3, Justification for Dose, of the NIH/FDA clinical protocol template in the clinical-trial-protocol skill applies to both the study intervention(s) and the control product(s). The study intervention is the template's term for the drug, biologic or device under study. For these products, the writer is asked to justify three things: the route of administration, the planned maximum dosage, and the dosing regimen, including the starting dose. Section 4.3 sits within Section 4, Study Design, after 4.1 Overall Design and 4.2 Scientific Rationale for Study Design.